**The "Rewind code (checkpoints)" row in Claude Code**

Running `/config` in Claude Code shows a row labeled **Rewind code (checkpoints)**. It switches file snapshots on or off, and those snapshots of Claude's edits are what `/rewind` uses to restore files. A change made in that row is saved to your user settings in `~/.claude/settings.json`, and the key it writes there is `fileCheckpointingEnabled`.